Creating, getting, updating, deleting, listing and sharing maps each have a correspondingly named tool in the Felt Maps plugin on the Claude marketplace. In that order, the tools are `create_map`, `get_map`, `update_map`, `delete_map`, `list_maps` and `share_map`. Alongside these six map tools, the plugin offers one named `who_am_i`.